A retail chain's systems analyst has two Zoom Phone chores: apply one prepared configuration to the stores' shared spaces, and change the numeric code on a single stockroom entry after a staff change. The Common Areas tag of the Zoom Phone API has an operation for each.

```
POST  /phone/common_areas/template_id/{templateId}   ApplyTemplatetoCommonAreas
PATCH /phone/common_areas/{commonAreaId}/pin_code    UpdateCommonAreaPinCode
```

The first applies a template to common areas, and its path identifies the template through `templateId`, after the literal segment `template_id`. The second updates a common area's PIN code, and its path identifies that one common area through `commonAreaId`. These methods, paths and operation IDs are listed in `skills/rest-api/references/phone.md`, the Phone endpoint inventory of the partner-built Zoom plugin in Anthropic's knowledge-work-plugins repository. It advises checking the Zoom API Hub operation page for the exact scopes before implementation.